**Q: Which keys are valid inside `configs` for the Claude computer toolset?**

In the beta Messages API (`POST /v1/messages`), the `configs` object of a `computer_toolset_20260801` entry holds overrides for individual members of the computer tool family, and it is keyed by member name. It accepts 17 keys:

`type`, `cursor_position`, `double_click`, `hold_key`, `key`, `left_click`, `left_click_drag`, `left_mouse_down`, `left_mouse_up`, `middle_click`, `mouse_move`, `right_click`, `screenshot`, `scroll`, `triple_click`, `wait` and `zoom`.

Each key is optional and takes that member's config object or null. Watch out for `type`: inside `configs` it is the name of a member, which is separate from the entry's top-level `type` field that holds `"computer_toolset_20260801"`. A member whose key you omit keeps its defaults.